**When an ask rule covers a flagged recursive delete (Claude Code)**

An ask rule that covers a recursive delete does not necessarily bring up its prompt first. In places where a user can allow a blocked command, a delete flagged by the safety check is blocked at the start, and the rule's prompt appears only after the user permits a retry. This order of events belongs to auto mode as changed in Claude Code 2.1.352.